An economics lecturer is preparing a class on how people trade on the outcomes of future events. She wants real examples for her students, showing both the events and the contracts that can be traded on them, and she wants to gather them in conversation with Claude.

The Gemini MCP plugin, which brings the Gemini digital-asset exchange into Claude, gives Claude access to Gemini's prediction-market events and their tradable contracts. A prediction market is one where contracts are tied to the outcome of an event. Two of the plugin's tools are named for this area:

```
gemini_list_prediction_events
gemini_get_prediction_event
```

The lecturer adds the plugin from its listing in the Claude plugin marketplace on claude.com, where it appears as "Gemini", and asks about events in natural language. The listing describes the plugin as read-only, and the same single connection also carries Gemini's public market data.